**File-name handling in the `ant` CLI and customer-supplied key values**

The `ant` CLI treats a value such as `@.env` as a file name and sends the contents of that file. This matters when you register a customer's key for Enterprise Frontier Safeguards (EFS) through the Claude Platform Admin API, since the values come from outside your company. Accept a value only when every character is a letter, a digit, `:`, `/`, `.`, `-` or `_`.